**Using `-v -S none` to check keys that `ssh` already trusts**

Adding `-v -S none` to an `ssh` command shows the fingerprints of keys that `ssh` already trusts. Use it when Claude Desktop refused a host key but terminal `ssh` logs in or requests a password with no question about the key. Don't enter a password. Each `Server host key:` line gives a fingerprint, and the next `Host '<name>' is known` line names its machine. Compare each fingerprint with that machine's own. For a jump host with no `Server host key:` line, run this as well and compare its fingerprint:

```bash
ssh -v -S none <jump host>
```